**I left my legal summarization prompt open-ended on purpose so that Claude could use its own judgment. Was that a mistake?**

For legal summaries, it usually works against you. Any given document can be summarized in many valid ways, and none of them is the one correct version. When Claude gets no clear direction, it can have difficulty deciding which details belong in the summary and which to drop. You get optimal results by identifying the specific information you want included and telling Claude exactly that. With a sublease agreement, for instance, you might ask for the parties, the property details, the term and rent, each side's responsibilities, consent and notice requirements, and special provisions such as parking or subletting restrictions.